**Where OAuth and app context decryption belong**

When deciding whether frontend or backend code in a Zoom Contact Center integration should handle OAuth and the decryption of app context, the preferred answer is the backend, wherever that is possible. This recommendation appears in the partner-built Zoom plugin for Claude, among the Security and Identity rules of its document titled "Contact Center Architecture and Lifecycle."